**Q: Two test cases, both passing on Opus. Enough for an Agent Skill?**

Not yet, on either count. Anthropic's checklist for sharing an Agent Skill asks for at least three evaluations, so two leaves you one short. It also asks that the Skill be tested with three Claude model families, namely Haiku, Sonnet and Opus. Passing on Opus covers only one of them.

To reach the minimum, write a third evaluation and then test the Skill with Haiku and Sonnet too. Three is a floor, so more evaluations are fine. The testing part of the checklist has two further items: trying the Skill in real usage scenarios and, where applicable, incorporating team feedback.